`thinking-binding-controls-2026-08-01` is the Claude API beta header that enables `thinking.block_binding.prefix_mismatch_behavior`, the setting that decides what happens when a thinking block fails the preserved-thinking prefix check. With compaction, it's sent in addition to `compact-2026-09-04`. This Python SDK request on Claude Fable 5.1 carries both, with `history` holding the conversation's messages:

```python
response = client.beta.messages.create(
    model="claude-fable-5-1",
    max_tokens=8192,
    betas=["compact-2026-09-04", "thinking-binding-controls-2026-08-01"],
    thinking={
        "type": "adaptive",
        "block_binding": {"prefix_mismatch_behavior": "error"},
    },
    messages=history,
)
```